The "Model Context Protocol" (MCP) module belongs to the Claude Academy course "Claude with Google Cloud's Vertex AI". Its lessons cover MCP clients, defining tools with MCP, the server inspector and implementing a client. It also teaches defining resources, accessing resources, defining prompts and using prompts in the client, and it ends with an MCP review and a quiz.